Creative value and production each get their own lesson early in the Claude Academy course "AI Fluency for creative work". Someone looking for them should search for the titles "The creative value lens" and "The production lens", listed in that order. The course groups this pair of lessons under one heading, "The Creative Lenses", placed right after the welcome lesson.